In a website builder for restaurants, Claude passes a long block of page markup to one tool and a short page name to another. The preview stays still while the markup is being generated, and the developer has been hunting for a single request-wide switch to fix it.

The stall comes from the default behavior of the Claude Messages API. It buffers each key and value in a tool call's `input` until that pair is complete, so streaming events can be delayed while the model generates a value.

Claude tool use supports fine-grained streaming of tool parameter values, and the switch is per tool. Enable `eager_input_streaming` on each individual tool that should use it. Here that means the markup tool, while the page-name tool can be left as it is. A later tool with long values needs `eager_input_streaming` enabled on it as well.